**Which headers go first in a Zoom Windows C++ file**

To compile a C++ file that uses Zoom's Windows Meeting SDK, two includes have to precede every SDK header, in this sequence:

```cpp
#include <windows.h>  // first
#include <cstdint>    // second
```

Only after them come the SDK's own headers, which also have a specific order. The rule appears among the key debugging learnings of the zoom-meeting-sdk-windows skill in Anthropic's knowledge-work-plugins repository, under the heading "Include Order is CRITICAL", with a pointer to its Build Errors Guide.